**16 at once, 1,000 per run**

Fanning out one agent per item over several hundred items does not start them all together. No more than 16 are active at any moment, and a machine with few CPU cores gets a lower number; the remaining work waits in a queue for an open slot. The total for one run is capped at 1,000 agents. These are the concurrency and per-run limits of dynamic workflows, the Claude Code feature in which a script written by Claude orchestrates subagents through the `Workflow` tool.